`permission_mode` (Python) and `permissionMode` (TypeScript) set the Claude Agent SDK's permission mode, the global control over Claude's tool use, when a query is created. Python passes it inside `ClaudeAgentOptions`, imported with `query` from `claude_agent_sdk`. TypeScript passes it in the `options` object given to `query`, which comes from `@anthropic-ai/claude-agent-sdk`.

```python
import asyncio
from claude_agent_sdk import query, ClaudeAgentOptions


async def main():
    async for message in query(
        prompt="Help me refactor this code",
        options=ClaudeAgentOptions(permission_mode="default"),
    ):
        if hasattr(message, "result"):
            print(message.result)


asyncio.run(main())
```

```typescript
import { query } from "@anthropic-ai/claude-agent-sdk";

const q = query({
  prompt: "Help me refactor this code",
  options: { permissionMode: "default" }
});
```